**Viewing on-demand video channels in Zoom Events**

Listing channels, getting the details of one on-demand video (VOD) channel and listing its videos are the three read operations for Zoom Events VOD channels, named List channels, Get VOD channel details and List VOD channel videos. In the classic OAuth scopes reference that ships with the partner-built Zoom plugin for Claude, all three fall under `zoom_events_vod_channels:read` and equally under `zoom_events_vod_channels:read:admin`.